A developer at a travel company has 900 test cases for an itinerary assistant built on the Claude API. Nobody can read them all, so she asked a model "is this test okay?" with only the question pasted in, and got vague, alarmed replies.

A per-case LLM auditor fits here: one isolated model call per eval case, using a tight prompt. It supplies three inputs, namely the case's prompt, the reference answer, and a description of how the grader decides pass/fail.

```
Be conservative - only flag when reasonably confident.

PROMPT:
{prompt}

REFERENCE ANSWER:
{gold}

GRADER BEHAVIOUR:
{grader_description}

For each issue answer yes/no with a one-line reason if yes:
```

The list of issues to check follows that last line. The auditor answers yes or no for each and gives a one-line reason for every yes.